Adding `response.usage` logging is a change worth proposing in its own right when an application built on the Claude API doesn't yet record token usage for each request. It belongs with the free wins, the group of cost changes that leave output quality untouched. Profiling does not have to wait for it: note the logging change as a diff to make, and continue for now with an estimate drawn from the request-building code.